After pasting a snippet into `pyproject.toml`, a developer of a vinyl-record cataloguing tool finds that Claude mocks work again but the project's usual pytest flags are gone. The pasted `addopts` line replaced the old one.

The snippet loads `tests/_alias_httpx.py`, an early plugin that imports `httpx2` and calls `httpx2.alias_httpx()`. Tests for the `anthropic` Python SDK 1.x need it when they rely on tools that patch `httpx`, such as `respx` or `pytest-httpx`, because the SDK now runs on `httpx2`. The option is meant to be merged into an existing `addopts` value and should not overwrite it:

```toml
[tool.pytest.ini_options]
addopts = "<existing options> -p tests._alias_httpx"
pythonpath = ["."]
```

Nothing ties this to `pyproject.toml`. A project that keeps its pytest settings in `pytest.ini`, `setup.cfg` or `tox.ini` makes the equivalent change there, and it works the same way.